At a small publisher, an editor maintains the house style instructions in a text file. The developer of the copyediting agent opens that file in Python, reads it into a variable and passes the text along on every run.

The Python Agent SDK can load a custom system prompt from disk through `SystemPromptFile`, so no string needs to be passed. It has two fields, both required: `type` must be `"file"`, and `path` points to the file containing the system prompt.

```python
from claude_agent_sdk import ClaudeAgentOptions

options = ClaudeAgentOptions(
    system_prompt={"type": "file", "path": "prompts/house_style.txt"},
)
```

The SDK maps this to the Claude Code CLI's `--system-prompt-file` flag. It is also the form to choose as the style guide grows, since a string `system_prompt` is subject to operating system command-line length limits.